**Q: I'm new to this, so bear with me. I heard the Egnyte plugin for Claude can do more than return files, like answering questions about a document or summarizing it. Did I get that right?**

You did. The Egnyte MCP server, the server behind the Egnyte listing in the Claude marketplace, includes six tools for questions, summaries and agents. Two are named for documents: `ask_document` and `summarize_document`. One, `ask_ai_assistant`, is named for an AI assistant. The remaining three concern agents: `list_agents`, `ask_agent` and `get_agent_ask_status`. These tools sit among the 24 that the listing shows, and they fit its description of a server that lets AI agents analyze Egnyte content as well as search and retrieve it.